**Should my own CA's Secret be in the MCP tunnel Argo CD Application?**

*I like everything declared in one place. We use our own certificate authority with the Claude Enterprise MCP tunnel stack, so I planned to add the CA's Secret to the Application's manifests alongside the rest. Any reason not to?*

There is. A Secret that is part of the Argo CD Application's manifests could be removed by a prune or by a cascading delete. Keep the CA's Secret out of those manifests.

Be careful to distinguish two Secrets here. One is the CA's Secret, which this advice concerns. The other is created by the tunnel stack's setup component to store the certificates, and it carries the Application's name.